Nobody at a small translation-memory vendor remembers whether the network restriction on its Claude organization was ever switched on. A developer who inherited the admin scripts wants the answer from code before changing any ranges.

A read through the IP allowlist Admin API (beta), `GET /v1/organizations/ip_allowlist`, reports it in the `enforcement` field. When the allowlist is off, the field is `{ "type": "disabled" }`. When it is on, the field looks like this:

```json
{
  "type": "enabled",
  "admin_access": { "type": "any_address" }
}
```

The `admin_access` object is the value to check before the first write, because it shows whether there is a way back in. `any_address` means that admins or owners can open the settings page from any address, if the page is available to the organization; this should be tested from outside the list first. `listed_addresses_only` limits them to listed addresses.